**Q: I upgraded the Anthropic Java SDK and `client.beta().files()` now gives me differently shaped objects. Did something break on the server side?**

The change came from the SDK. Version 2.59.0 (2026-08-27) moved the beta Files and Skills services, `client.beta().files()` and `client.beta().skills()`, to the generally available (GA) shapes. They stopped sending the dated beta headers `files-api-2025-04-14` and `skills-2025-10-02`, and began returning the same shapes as `client.files()` and `client.skills()`. The model classes in the beta services have `Beta`-prefixed names, such as `BetaSkill`.

The older shapes were not removed from the API by that release: raw HTTP requests that still sent those two headers kept receiving the beta shapes. That is why a hand-written HTTP call and a Java SDK beta call could return different structures.